**Turn uses `speed`. Batch it after a pause?**

*C# SDK, Claude API. Live request sets `Speed`, Resumable Messages enabled, turn paused. Want to push the rest into a Message Batch. Allowed?*

No. With Resumable Messages (beta, header `resumption-2026-10-08`), a turn that sets `speed` can't move to a batch. The same holds for a turn that sets `fallbacks`. In the C# and Go SDKs these fields are named `Speed` and `Fallbacks`. Send the resumption token, the value that continues a paused turn, to `/v1/messages`, where the turn paused. This restriction is firmer than the general one: other turns moved between a batch and `/v1/messages` might fail with `resumption_token_unusable`, while turns with either of these two fields can't make the move to a batch at all.